**Q: Need to pin an earlier Claude Sonnet. IDs for 5.5, 5 and 4.6?**

On the Claude API, Claude Sonnet 5.5 is `claude-sonnet-5-5`, Claude Sonnet 5 is `claude-sonnet-5`, and Claude Sonnet 4.6 is `claude-sonnet-4-6`. These are three separate models, so use the ID that matches the version you mean. In particular, `claude-sonnet-5` selects Sonnet 5 itself; the default Sonnet is Claude Sonnet 5.6, `claude-sonnet-5-6`. To see the live context window and output limit of the version you pin, call the Models API from the Python SDK:

```python
m = client.models.retrieve("claude-sonnet-4-6")
m.max_input_tokens   # context window
m.max_tokens         # max output tokens
```